**A nightly job whose model was switched off**

Ben has a scheduled task in Claude Code on the web that triages new bug reports every night on a Sonnet model. His organization has just turned off that Sonnet version. He remembers an earlier occasion when such a task switched to Opus, and he plans to edit his tasks by hand to prevent a repeat.

The fallback is different now. In the Claude Code 2.1.352 release (December 17, 2026), Claude Code on the web changed scheduled tasks whose model the organization turned off. A Sonnet task, for example, usually runs on the newest allowed Sonnet instead of switching to Opus. This is the usual outcome and not a guarantee, so Ben may still want to check the tasks where the model matters most to him.